Replacing a hyphen with an underscore does not get a reserved header name accepted on an Anthropic OpenTelemetry destination, because the reserved-name check treats `_` as `-`. Among the names turned away are any that begin with `anthropic-`, `x-forwarded-`, `proxy-` or `content-`, as well as `user-agent`, `cookie` and `host`. These are examples and not the full list. The check covers the request headers configured in `headers_wo` on the `anthropic_beta_telemetry_destination` resource of the Anthropic Terraform provider.